A developer building a financial reporting assistant wants the agent to know the firm's house style on its very first run, with no one teaching it through conversation. On Claude Managed Agents, a memory store fits: it is a workspace-scoped collection of small text documents that persists across sessions. Seeding is optional, and it means writing reference material into the store before any session starts. In the Python SDK, the store ID is the first positional argument to `memories.create`:

```python
client.beta.memory_stores.memories.create(
    store.id,
    path="/formatting_standards.md",
    content="All reports use GAAP formatting. Dates are ISO-8601...",
)
```

A session that later attaches the store sees this memory as a file. Memory stores are in public beta, and the SDK sets the `agent-memory-2026-07-22` header automatically on `client.beta.memory_stores.*` calls.